**Q: Where do the files come from when Claude fills an upload field in the browser I run?**

From your side. The `file_upload` member of the Claude API's browser use tool sets files on a file-input element, identified by `target: RefTarget` (an element reference such as `ref_2`). The files are named by `paths` on the filesystem of your executor (the code that runs the browser), by `document_ids` that your application has staged, or by both; a call needs at least one of the two. The member is off by default:

```json
{
  "type": "browser_toolset_20260801",
  "configs": { "file_upload": { "enabled": true } }
}
```

Keep it disabled unless the task needs it, and run the executor in a container or virtual machine with no access to sensitive filesystems.